**One WebSocket protocol across five Zoom products**

After the connection is made, an RTMS client speaks the same WebSocket protocol no matter which Zoom product the stream comes from. That holds for all five products that support RTMS: Meetings, Webinars, Video SDK, Contact Center and Phone. What varies between them is the setup before the connection, such as the webhook events and the type of app. Both the product list and the protocol statement come from the Zoom plugin's RTMS webhooks reference in anthropics/knowledge-work-plugins.